**Diagnosing "why didn't I get paged" in PagerDuty**

When a PagerDuty responder asks "why didn't I get paged," Anthropic's pagerduty-api skill reference in the claude-tag-plugins repository points to one place as the ground truth. It is the user's ordered set of rules, each stating how many minutes to wait, which contact method to use and at what urgency. The phone, SMS, email and push methods are read or added at `GET/POST /users/{id}/contact_methods`. The rules are read or added here:

```
GET/POST /users/{id}/notification_rules
```